A cleanup script that only removes sessions leaves a step undone if the application also uploaded files. Imagine a developer who uploaded a few log files for Claude to examine and then deleted the session, the agent instance that did the work. The logs still call for a delete request of their own. Claude Managed Agents (beta) treats uploaded files and sessions as two things to delete separately through the API, and you are free to do either one at any time.